**Give me the blind spots. Which sessions will Claude's Compliance API session endpoints never hand back?**

Four kinds are left out of these Claude Enterprise endpoints:

1. Claude Code sessions authenticated with a Claude Console Developer API key, or run through a third-party cloud platform such as Amazon Bedrock.
2. Claude Code cloud sessions, including cloud scheduled tasks, unless they belong to a project in the new projects experience.
3. Local sessions (those on users' machines) from products other than Cowork and Claude Code, in organizations with HIPAA readiness enabled.
4. Local sessions for which zero data retention (ZDR) is in effect. They are missing from list results, and the retrieve and messages endpoints return 404 for them.